**Tool output that never appears in token counts**

A large `tool_result` normally matters for both context space and cost, but one kind on the Claude API affects neither Claude's context nor input/output token usage. It is the result that answers a call made by code in the code execution container. The script consumes the data, and just two things are counted afterward: the final code execution result, which is also the only part placed in context, and the response that Claude writes. This accounting belongs to programmatic tool calling, which requires tool version `code_execution_20260120` or later.